**How does my auth server know the user picked "Continue with Claude" when adding my connector?**

Look for the parameter `idp_hint=claude` on the request that Claude sends to your authorization endpoint. In the beta sign-up-from-connector flow, Claude adds it when the person clicks **Continue with Claude** in the dialog box:

```text
https://auth.example.com/authorize?response_type=code&client_id=CLAUDE_CLIENT_ID&...&idp_hint=claude
```

`CLAUDE_CLIENT_ID` stands for the client ID that your server uses for Claude, which is not your OAuth app's client ID. The hint asks you to sign the person in with their Claude account and bypass your login form. If the person clicks **Use a different login** instead, the request arrives without `idp_hint`.